**Archiving a credential wipes its secret, doesn't it? I'm cleaning up around our upgrade of self-hosted Claude Managed Agents to 0.20.0 and figured the archived ones were already dealt with.**

Don't count on that for anything archived before 0.20.0. The secrets of vaults or credentials that you archived on an earlier release can stay in your database or your secret manager.

Delete those vaults and credentials to deal with this. The timing is flexible: you can delete them before the upgrade or after it, so the task doesn't have to fit inside the maintenance window. List what you archived while running a release earlier than 0.20.0, both vaults and credentials, and delete each one.